**Decision guide: choosing a judge in the Claude Code Migration Kit**

The `code-migration` skill in Anthropic's repository anthropics/code-migration-kit-with-claude-code requires a judge before Step 1 of its six-step language migration. A judge is something that runs against both the old code and the new code through the public surface. The skill's reasoning is short: "Never start Step 1 without a judge — there's no exit condition without one." The question is settled after the feasibility report has been signed off.

**Does the existing test suite work through the public surface?** Then that suite is the judge, and it is carried to Step 6.

**Is the suite already written in a third language?** It also counts as the judge and goes forward to Step 6.

**Does the suite import internals?** Claude is told to run `prompts/00b-judge-setup.md`, which builds a portable parity harness. Validation needs two targets: the original code and deliberately broken code. Work halts at that prompt's sign-off gate.

The choice matters again near the end. When the translation queue has emptied, Step 4 (compile) runs through `prompts/05-survey-build.md` in the order survey build, machine queue, fixers without compiler access. That step is skipped entirely if it was dissolved into Step 3 (translate). Step 5 covers hello world and smoke. Step 6 is either an inherited suite burndown or a parity referee against the old code.

Parity still applies once the Step 6 done-gate has passed with both counts documented. Under `prompts/06-post-parity.md`, the port markers are collected and sorted into fix-now or document-and-close, and every fix ships as a separate flagged change that a parity re-run proves. That phase has a gate of its own.